The US is the hosting location for data, and the TestChimp Claude Code plugin is the companion with which the integration works best. Both statements come from a Claude marketplace listing for a platform that lets users plan, write, run and maintain tests from Claude. The listing that makes these two claims is TestChimp MCP.